**Is the Claude stream in Go a channel I can range over?**

*Ten years of Go made me expect a channel of events from the Claude API SDK's streaming call. What's the intended way to pull events, and is there cleanup?*

You get a stream object and advance it with method calls. In the Claude API Go SDK, put `defer stream.Close()` on the line right after `client.Messages.NewStreaming(...)`, which handles cleanup. Then use `stream.Next()` as the loop condition and `stream.Current()` to fetch the event for that iteration:

```go
stream := client.Messages.NewStreaming(ctx, params)
defer stream.Close()

for stream.Next() {
    event := stream.Current()
    _ = event // handle one event here
}
if err := stream.Err(); err != nil {
    log.Fatal(err)
}
```

Each pass through the loop gives you one event. `params` is an `anthropic.MessageNewParams`.